On Thursday a hiking-trail review site's search box stops returning results. The agent building the site broke it during Monday's session, tested only each day's new feature afterward, and saw nothing wrong when it reread the code.

For a Claude computer use agent whose work spans multiple sessions, end-to-end verification should run at the start of each session and not only after implementation. Browser-based checks catch regressions left by earlier sessions that code-level review alone misses.

In practice, the developer makes the first job of every session a walk through the running site: load the home page, search for a trail, open a result, post a review. Had Tuesday's session begun that way, the empty search would have appeared on screen before more work was stacked on it. Anthropic's engineering article "Effective harnesses for long-running agents" gives the details.